**`submitBatchAsr` and `listBatchJobs`**

`submitBatchAsr` and `listBatchJobs` are two operation IDs in the Scribe group of the Zoom AI Services API. They share one path and differ by HTTP method: `submitBatchAsr` submits a batch Scribe job with POST, and `listBatchJobs` lists batch jobs with GET. The partner-built Zoom plugin for Claude, in Anthropic's knowledge-work-plugins repository, lists both in its AI Services reference.

```
POST /aiservices/scribe/jobs    submitBatchAsr
GET  /aiservices/scribe/jobs    listBatchJobs
```